**Confirming which Claude model answered my eval requests**

*My config names the model, so that's the one that ran my eval. Is there really anything to verify?*

There is. Your config records what you asked for, while the response records what served the request. Run one smoke case, a single quick test, and read `model` from the response instead of from your config. The reason is silent server-side substitution: if it happens, it invalidates every comparison you make. For a Claude-powered app, this check must pass before round 1 of hill-climbing against a fixed eval. The `runner-scaffold.mjs` eval runner asserts it by default, but a runner you supply yourself needs the check.